Code Mode is a beta feature of Claude Code that Anthropic announced in its changelog on November 12, 2026. It is an experimental opt-in, so it stays off until a user enables it. When it is on, Claude writes JavaScript that calls the user's tools, MCP tools included, and reads back only what it needs from the results. The feature runs on Claude Opus 5.5, Claude Sonnet 5.5, Claude Haiku 5.5, or Claude Fable 5.2. The changelog entry carried the title "Code Mode trims tool output in Claude Code."